A team that wants a model to work in an unfamiliar field can skip retraining and instead supply material about that field as context in the prompt. The model then adapts to the new domain from what the prompt provides. This ability, domain adaptation by contextual prompting, was named a key advantage of prompting in the Claude documentation that the July 2, 2024 Claude Cookbook guide on retrieval augmented generation (RAG) drew on for its questions and answers.